**Q: Our knowledge is scattered between Slack and Microsoft 365, and people waste ages hunting for things. Does Claude Team have some way to search it all from one spot, and will I have to set it up for each employee?**

The Claude Team plan includes enterprise search, a dedicated search project that gives unified access to your organization's knowledge. It searches across Slack, Microsoft 365 and custom connectors. The project comes pre-configured with optimized search instructions, so nobody has to write them from scratch. You also won't need to add it employee by employee, since it is provisioned automatically for all members of the organization. Standard seats include it.